Start from the question when picking an Anthropic API for organization data. A platform, IT, or FinOps team asking about overall usage and cost wants aggregated figures, which come from the Claude Enterprise Analytics API or the Claude Code Analytics API. A security, legal, or compliance team asking about particular events wants one record per event, and those records come from the Compliance API.